**Q: New here. We run Claude Haiku 4.5 with a custom `top_p`. Does its output carry some kind of AI watermark?**

It might not. The Claude Platform release notes of November 16, 2026, announced that text generated by Claude Haiku 4.5, Claude Sonnet 4.5, Claude Opus 4.5, and Claude Opus 4.6 carries Anthropic's text watermark on supported platforms. The exception concerns sampling parameters: if a request to one of these four models sets `temperature`, `top_p`, or `top_k` to a non-default value, the text might not carry the watermark. Your custom `top_p` falls under that exception.

The Claude Help Center article "How Claude marks AI-generated content" lists which platforms are supported.